1.5 seconds is how long a background command has to stop, once asked, before Claude Code force-kills it. Earlier versions could leave such commands running in fullscreen mode. The forced kill after that interval was introduced in Claude Code 2.1.300 as a change to what happens on exit.